A contractor has inherited a half-finished Android app for a fitness studio's live classes. The meeting library starts up, and he needs to work out where the app should prove it is allowed to use that library. The Zoom plugin, a partner-built plugin in Anthropic's knowledge-work-plugins repository, places this in step three of its Meeting SDK Android lifecycle: authentication for SDK access. It comes after SDK initialization, which is step two, and before the join/start meeting request, which is step four. The guide names the options as non-login/API user paths or a signed flow. He therefore initializes the SDK first, authenticates by one of those routes, and sends the request to join or start a class only afterwards.